**Worked example: a founder without a lawyer sets up litigation-legal**

Suppose a founder with no regular attorney installs the litigation-legal plugin from anthropics/claude-for-legal and runs its setup skill, `/litigation-legal:cold-start-interview`. This is the course the skill prescribes.

Part 0 asks who will use the plugin day to day and offers three answers: a lawyer or legal professional, a non-lawyer with attorney access, or a non-lawyer without regular attorney access. Founders are listed as an example under the second answer, but that one presumes an in-house or outside attorney to consult. This founder has none and picks the third.

As with any non-lawyer, Claude is to say that it will pause before steps with legal consequences. The list covers sending a demand, responding to a subpoena, issuing or releasing a legal hold, filing a brief, submitting a privilege log, designating documents in discovery, closing a matter and accepting a settlement. At each, it will ask whether an attorney has reviewed the step and prepare a short brief so that the conversation goes quickly.

Because the founder chose the third answer, Claude also names the fastest starting point for finding counsel, the professional regulator's referral service. A US founder would turn to the state bar. In England & Wales it is the SRA or Bar Standards Board, and in Scotland, Northern Ireland, Ireland, Canada or Australia the Law Society. Many offer free or low-cost initial consultations, the skill notes.

The founder then says "pause" and leaves. When the command is run again and the paused configuration is found, Claude is instructed to name the section where setup stopped, offer to continue there or start over, and skip questions already answered.